**The prompt-based approach to advisor length is a soft request**

The prompt-based approach asks the advisor model for short guidance through a line in the user message. With the beta advisor tool (`advisor_20260301`, Claude Messages API), it biases the advisor toward brevity without risking a mid-thought cut. The advisor can go over the stated limit, so request roughly 80 percent of your true ceiling. When cost or latency needs a guaranteed bound, set `max_tokens` on the tool definition, which is a hard ceiling. Both can be used in the same request.